`group.actor.user_id` is the field to group on when using Usage and Cost Analytics API cost rows to spot week-over-week jumps in Claude Enterprise spend. Pull daily rows for the trailing 2 weeks, collect them by that ID, and total the most recent 7 days and the 7 days before for each member. Flag anyone whose recent total exceeds the earlier one by a multiple you select, such as three. Follow up by contacting the member or changing the cap with `POST /v1/organizations/spend_limits`.